After reading the request builder of a pharmacy-shelf restocking agent on Claude Sonnet 5.5, a developer feels sure that the summarizer is what wipes Claude's earlier reasoning, and wants to rewrite it at once.

Reading code is the weakest of three sources for finding edits that break preserved thinking, the check that invalidates a `thinking` block when the `system` prompt, `tools` or earlier messages change. In order of evidence they are:

1. The API's own diagnosis, obtained by replaying conversations.
2. A diff of consecutive request bodies.
3. The code.

The working order differs from that ranking. The diff and the code read come first, because they show where to look before money goes to replays. They are needed again afterwards: once the API has named the shape of the edit, such as `pattern=first_message_rewritten` in the Claude API's diagnosis header, the diff and the code trace it to a specific line.